An MCP server listed in `claude_desktop_config.json` is not guaranteed to run as a single instance. Claude Desktop can run several copies of it at once, for example one copy for chat and another for Cowork and the Code tab (Claude Code in Desktop). If the server uses a fixed port, a lock file, a data file, or background sync, make sure that several copies can run side by side.